# Conversation: excluding one repository from a wildcard in a Claude Tag Bundle

Priya and Tomás maintain a Claude Tag Bundle, which sets the GitHub repositories that Claude can use in Slack. They change it through the Claude Tag API, a beta limited to Claude Enterprise organizations. Its write list is `["acme-labs/*", "acme/web"]`.

**Tomás:** The labs team wants `acme-labs/archive` out of the Bundle, but I see no entry to delete.

**Priya:** The `acme-labs/*` entry covers it. An `owner/*` entry grants whatever Claude's GitHub App reaches in that GitHub organization, today or later. A named repository comes out when you send its list without it, and an empty list clears every entry. Under a wildcard, you replace the wildcard with the repositories you want to keep.

**Tomás:** Does that cost us anything?

**Priya:** Repositories that the App reaches afterward are no longer covered by the list. The replacement also counts as adding those names, and organizations with restricted changes can't do that.

**Tomás:** What if they only want Claude to stop writing to it?

**Priya:** Then send `repositories` and `read_only_repositories` together in one request, with `acme-labs/archive` in the read-only list. The wildcard still has to be replaced, because the lists can't overlap.

**Tomás:** And after that Claude can't write to it?

**Priya:** It still can in any channel where another Bundle grants write access. Full removal has a similar gap, so before removing it we check what access would remain, such as access through a second Bundle.